When a skill in Anthropic's claude-for-legal law-student plugin falls back on a default that the student ought to tune, it says so. The student can respond by telling a skill to record a new position, by opening the file and changing it by hand, or by running setup again. All three routes change the same thing, the study profile stored as `CLAUDE.md`, which is meant to get better with continued use of the plugin.